# Troubleshooting: data missing from Claude Code traces

These entries cover Claude Code's OpenTelemetry traces (beta) when spans arrive but some expected records don't.

## A `claude_code.tool` span has no `tool.output` event

`tool.output` is the span event that holds a tool's returned content. Check these causes in order:

1. **The gate is off.** The event needs `OTEL_LOG_TOOL_CONTENT=1`.
2. **The call was Edit or Write.** Add `OTEL_LOG_TOOL_DETAILS=1`, bearing in mind that it adds arguments for other tools as well.
3. **The version is too old.** MCP tools, WebFetch, and WebSearch record the event on Claude Code v2.1.283 or later.
4. **The call raised an error.** Claude Code writes the event from a successful return, so failed calls of any tool leave none.
5. **The tool isn't covered.** Only Read, Edit, Write, Bash, WebFetch, WebSearch, and MCP tools qualify.
6. **Read returned something other than file text**, such as an image or a PDF.
7. **A web call was backgrounded.** When Claude Code moves a running WebFetch or WebSearch to the background so that a waiting message can reach Claude, nothing is recorded, including the result that comes later.

## No `claude_code.hook` spans appear

Hook spans exist only under detailed beta tracing, which needs both `ENABLE_BETA_TRACING_DETAILED=1` and `BETA_TRACING_ENDPOINT`. Project and local settings ignore both variables, so define them in your shell, user settings, or managed settings. Interactive CLI sessions additionally need your organization on the allowlist for the feature, while Agent SDK and non-interactive `-p` sessions don't.

Setting the pair also changes where logs and traces go. Use it for debugging and keep it out of production, because export volume is high and its content attributes fall outside the stable span schema.